**One helper for every passage**

Kofi is building a Claude assistant for a cycling club's rulebook. He wants one small Python function that takes any passage or member question and hands back numbers he can compare, and that doesn't fail when nothing comes back.

The Claude Academy course on Vertex AI provides this pattern with the Google GenAI SDK (`pip install google-genai`) and the embedding model `text-embedding-005`, since Claude can't generate embeddings directly:

```python
from google import genai

client = genai.Client(
    project="YOUR_PROJECT_ID",
    location="global",
    vertexai=True
)

def generate_embedding(text):
    response = client.models.embed_content(
        model="text-embedding-005",
        contents=text
    )

    if not response.embeddings:
        return []

    return [e.values for e in response.embeddings]
```

The text goes in the `contents` argument of `client.models.embed_content`. If the response holds no embeddings, the function returns `[]`. Otherwise it collects `e.values` from each item in `response.embeddings`, which are the floating-point numbers representing the text's semantic meaning. Kofi uses them as the basis for semantic search over the rulebook.